A reading interventionist notices that her students lean on the same two supports from the first question to the last, so she never sees what they can do alone.

Rule R7, "Within-level progressive scaffolding," in the ELA reference of Anthropic's `k12-lesson-differentiation` skill sequences each tier's tasks with progressive cognitive demand instead of uniform difficulty. For the below-level tier it sets a fade pattern for embedded scaffolds, the supports printed on a task:

| Task | Embedded scaffolds | Pattern |
|---|:-:|---|
| Task 1 | Up to 2 | Scaffolded |
| Task 2 | Up to 1 | Guided |
| Task 3+ | 0 embedded | Independent |
| Exit ticket | 0–1 | Mastery check |

The stated goal is a true fade (2 → 1 → 0), not the same scaffold density across all tasks. Following it, she might print an organizer and a sentence support on Task 1, keep one on Task 2, and print neither on Task 3.